# Code review: web tool definitions for the Claude API beta Messages endpoint

A pull request proposes these tool definitions for `POST /v1/messages`:

```json
[
  {
    "type": "web_search_20250305",
    "name": "web_search",
    "allowed_domains": ["example.com"],
    "blocked_domains": ["example.org"],
    "allowed_callers": ["code_execution"]
  },
  {
    "type": "web_fetch_20250910",
    "name": "web_fetch",
    "url_sources": {
      "user_input": {"type": "only", "tools": []},
      "server_tool_results": {"type": "only", "tools": ["web_search"]}
    }
  }
]
```

**Comment 1: both domain lists.** On `web_search_20250305`, `allowed_domains` and `blocked_domains` cannot be combined. Since `allowed_domains` already restricts results to the listed domains, drop `blocked_domains`, whose job is to keep its domains out of results.

**Comment 2: `allowed_callers`.** The value `"code_execution"` is not among the accepted ones. This optional array takes `"direct"`, `"code_execution_20250825"`, `"code_execution_20260120"` or `"code_execution_20260521"`.

**Comment 3: `user_input`.** This key says whether URLs in user messages are fetchable, and it has no `only` or `except` form. Use `{"type": "all"}` or `{"type": "none"}`.

**Comment 4: the `tools` list.** Bare strings are the wrong shape. Every entry is an object with `type` set to `"tool_reference"` and a `name`. Under `server_tool_results` the name is that of a server tool in the request's `tools[]`, whereas `client_tool_results` would take client tool names.

The revised definitions:

```json
[
  {
    "type": "web_search_20250305",
    "name": "web_search",
    "allowed_domains": ["example.com"],
    "allowed_callers": ["code_execution_20260521"]
  },
  {
    "type": "web_fetch_20250910",
    "name": "web_fetch",
    "url_sources": {
      "user_input": {"type": "all"},
      "server_tool_results": {
        "type": "only",
        "tools": [{"type": "tool_reference", "name": "web_search"}]
      }
    }
  }
]
```